**Q: Writing up the history of our long-document pipeline. Which Claude models could take a million tokens as of early February 2026, and was it normal pricing?**

On February 5, 2026, three models had the 1M token context window, all in beta: Claude Sonnet 4, Claude Sonnet 4.5, and Claude Opus 4.6, which was added that day. Pricing was not flat, because long context pricing applied to requests exceeding 200k input tokens.

Those terms changed soon after. On March 13, 2026, the 1M window left beta for Claude Opus 4.6 and Claude Sonnet 4.6 at standard pricing. On March 30, 2026, Anthropic announced that the beta for Sonnet 4.5 and Sonnet 4 would be retired on April 30, 2026.